**The `claude_session_entries` table**

`claude_session_entries` is the table in which `PostgresSessionStore`, the reference Postgres session-store adapter for the Claude Agent SDK for TypeScript, keeps one row per transcript entry. The `id` column orders entries within a `(project_key, session_id, subpath)` key, and a NULL `subpath` marks the main transcript. The index `claude_session_entries_key_idx` covers those three columns plus `id`. The adapter is example code and is not maintained for production.

```sql
CREATE TABLE claude_session_entries (
  id          BIGSERIAL PRIMARY KEY,
  project_key TEXT NOT NULL,
  session_id  TEXT NOT NULL,
  subpath     TEXT,               -- NULL = main transcript
  entry       JSONB NOT NULL,
  created_at  TIMESTAMPTZ NOT NULL DEFAULT NOW()
);
CREATE INDEX claude_session_entries_key_idx
  ON claude_session_entries (project_key, session_id, subpath, id);
```